**Pre-delivery checklist for a dcf-model workbook**

This checklist follows the six-part quality rubric of the dcf-model skill in Anthropic's anthropics/financial-services repository, which guides Claude in building discounted cash flow (DCF) models, and pairs it with errors the skill calls common.

**Revenue and margins** should be realistic and based on historical performance. In the cash flow projection, confirm that:
- Operating expenses are based on revenue, not gross profit.
- Depreciation and amortization (D&A) and capital expenditure (CapEx) percentages fit the business model.
- Working capital changes and net operating profit after tax (NOPAT) are calculated correctly.
- Tax rates are consistent between years.

**Cost of capital** should use proper capital asset pricing model (CAPM) methodology. In the weighted average cost of capital (WACC), confirm that:
- Book and market values are not mixed in the capital structure.
- Equity beta is not incorrectly used instead of asset (unlevered) beta.
- The right tax rate is applied to the cost of debt.
- The risk-free rate is the current 10-year Treasury.
- The model adjusts for a net debt versus net cash position.

**The other four criteria** are comprehensive sensitivity analysis that shows valuation ranges, a clear terminal value calculation with supporting rationale, a professional structure that enables scenario analysis, and transparent documentation of all key assumptions.

**Recalculation** follows any creation or modification of a standalone .xlsx file, using the `xlsx` skill's script:

```bash
python recalc.py [path_to_excel_file] [timeout_seconds]
```

It recalculates all formulas in all sheets with LibreOffice and checks every cell for #REF!, #DIV/0!, #VALUE!, #NAME?, #NULL!, #NUM! and #N/A. All errors must be fixed and the script re-run until its status is "success" before delivery.